**Once Zoom tells me that a user removed my app, what am I required to do? An older project of mine used a verification token for webhooks.**

Two things are required, according to the zoom-oauth skill in the partner-built Zoom plugin (anthropics/knowledge-work-plugins). The app must delete all associated user data after receiving the `app_deauthorized` event, which is the webhook Zoom sends to public apps when a user removes them. It must also verify the webhook signature, and the skill says to use the secret token for that. The verification token from your older project was deprecated in October 2023, so the handler should rely on the secret token instead.